Usage and Cost Analytics API is the name of the Claude Platform API that pairs with data residency for reporting: it tracks usage and costs by inference geo. Inference geo is the geography in which model inference runs, set through `inference_geo` to `"us"` or `"global"`. The breakdown is relevant to spending because, on Claude 4.6 and later models, `"us"` inference is priced at 1.1x the standard rate while `"global"` routing uses standard pricing.